**How many tokens does wordiness really waste in a Skill? Numbers, please.**

Take an "Extract PDF text" section in an Agent Skill's `SKILL.md`. The concise form is approximately 50 tokens, made of one line naming the Python library pdfplumber and a snippet:

````markdown
## Extract PDF text

Use pdfplumber for text extraction:

```python
import pdfplumber

with pdfplumber.open("file.pdf") as pdf:
    text = pdf.pages[0].extract_text()
```
````

The too-verbose form runs to approximately 150 tokens, about three times as many. It spends them defining PDF as Portable Document Format, arguing that pdfplumber is easy to use among many available libraries, and noting that it must be installed with pip. The short version is the good one because it assumes Claude already has information about PDFs and how libraries work.